Players of a fantasy tabletop game use a companion app to invent names and backstories for tavern keepers. The developer built it on Claude Opus 4.5 and exposed a "creativity" slider that feeds a number into every Messages API request. After the model ID changed to `claude-opus-5-6`, calls began failing with a 400 error, and resetting the slider to its default was no dependable cure.

The slider writes to `temperature`, one of three sampling parameters alongside `top_p` and `top_k`. On Claude Opus 5.6, including any of them can return a 400 error, even when the value is the default. This affects code arriving from Claude Opus 4.6, Claude Opus 4.5 or Claude Opus 4.1.

The fix is to omit all three from the request and guide behavior with prompting. The slider can choose wording instead, such as "Give each character a strange, unexpected name" or "Keep names plain and familiar."